**The second Claude Managed Agents session I launched on our GitHub repo came up quicker than the first one did. Fluke, or is something being reused?**

That matches how the platform is designed. When you mount a repository through a `github_repository` session resource, it is cloned into the session container during initialization, before the agent starts working. Claude Managed Agents caches these repositories, and later sessions that use the same repository start faster as a result.

You still declare the resource on each new session in the usual way: a `resources` entry with `type: "github_repository"`, the repository `url` and an `authorization_token` (a GitHub Personal Access Token with access to the repo). The speedup applies to sessions that mount a repository an earlier session already used.